To reconstruct a confusing week, a developer at a drone-photography studio scrolls through the organization's history of actions. Colleagues recall several blocked attempts to save a security sign-off and one removal, yet only the removal is listed.

This matches how the Activity Feed treats the Security posture page in claude.ai. A save that the page refuses because of a comment the organization cannot see, or a comment that couldn't be loaded, records no activity. Clearing an attestation is recorded. The activity for the clear, however, does not indicate that a comment was deleted, even though clearing irreversibly deletes the attestation's comment, visible or not. The developer can confirm from the feed that a clear happened, but the refused attempts and the loss of a comment cannot be read from it.